**Q: The reachability audit handed me an inventory of early-reachable code paths. So each of these is a vulnerability I need to triage by severity?**

No. In the Claude Security plugin's Early Reachability Audit (stage 2 of its attack-surface-analysis skill), an inventory item is an audit priority, not a vulnerability. The inventory lists sensitive or complex code paths that can be reached before authentication, without victim interaction, or before the protocol state transition that should gate them. No exploitability is claimed for any item. Many entries are code that has to be reachable early, and their rank shows where review effort should go first. Individual bugs may turn up along the way, but they are a byproduct, and their severity is not the point of this stage.